Every data scientist on Aiko's team keeps a small helper program in their own home folder, so the path differs per person. She had started writing one approval line per employee for Claude Code, and the list kept growing.

One entry can do it. Before matching, Claude Code expands `${VAR}` and `${VAR:-default}` references in both a `serverCommand` or `serverUrl` policy entry and the MCP server's configured value:

```json
{ "serverCommand": ["${HOME}/bin/server"] }
```

This entry in `allowedMcpServers` matches a `.mcp.json` server written with the same `${HOME}` reference or with the expanded path. Colleagues on Windows need an entry that uses a variable set there, such as `${USERPROFILE}` in place of `${HOME}`. The entry still depends on the launching shell's value for the variable, so for entries Aiko relies on for enforcement, literal commands and URLs are the recommended form.